Aiko is writing integration tests with a fake HTTP server, and she needs to know which routes her Rust provisioning service will hit when it sets up and edits her organization's Claude configuration.

Her service manages Claude Tag bundles, a beta organization resource identified by `bundle_id`, through `client.beta().organization().claude_tag().bundles()` in the Anthropic Rust SDK. Four routes need stubs:

| Method | Endpoint | Returns |
| --- | --- | --- |
| `create(BundleCreateParams)` | `POST /v1/organizations/claude_tag/bundles` | `BetaClaudeTagBundle` |
| `retrieve(BundleRetrieveParams)` | `GET /v1/organizations/claude_tag/bundles/{bundle_id}` | `BetaClaudeTagBundle` |
| `update(BundleUpdateParams)` | `POST /v1/organizations/claude_tag/bundles/{bundle_id}` | `BetaClaudeTagBundle` |
| `list(BundleListParams)` | `GET /v1/organizations/claude_tag/bundles` | `Page<BetaClaudeTagBundle>` |

Creating and updating both use `POST`, so her fake server has to tell them apart by whether the path ends in a bundle ID. Only `list` returns a page; the other three calls each yield one bundle.